Questions come first, approvals follow, and at the end there is working code that runs a Claude app on example inputs and grades what it returns. A user who goes through this process is meant to leave with a runnable eval they trust instead of reading material on the subject of evals. The interview is launched by `/claude-api build-eval`, one of the commands of the `claude-api` skill.